**Reference: the MuleSoft MCP server's tools, sorted by verb**

The Claude marketplace listing for the MuleSoft plugin displays 24 tool names for the MuleSoft MCP (Model Context Protocol) server. Each name opens with one of six verbs, and sorting by verb makes the list easier to remember.

**apply (1):** `apply_policy_to_instance`.

**check (2):** `check_control_scope_targets` and `check_policy_conformance`.

**create (4):** `create_automated_policy_strategy`, `create_control`, `create_omni_gateway` and `create_scanner`.

**delete (2):** `delete_automated_policy_strategy` and `delete_governance_strategy`.

**get (2):** `get_business_group` and `get_mcp_server_state`.

**fetch (13):** This is the largest group, and its names fall into five subjects.

- Policy and controls: `fetch_automated_policy_template` and `fetch_control_ruleset`.
- Cost: `fetch_cost_overview`, `fetch_cost_instances`, `fetch_cost_instance_timeseries` and `fetch_cost_optimization_recommendations`.
- Governance: `fetch_governance_services` and `fetch_governance_service_report`.
- Monitoring: `fetch_monitoring_overview`, `fetch_monitoring_instance` and `fetch_monitoring_drill_down`.
- Services: `fetch_services` and `fetch_service_facets`.

Reading across the verbs shows how each subject is spread out. Cost and monitoring appear only under `fetch`. Governance shows up under `fetch` twice and under `delete` once. Policies and controls are the most widely distributed subject, with eight tools that span apply, check, create, delete and fetch. Six names belong to none of those subjects: the scanner and omni gateway creation tools, the two service tools and the two `get` tools.

The listing supplies no descriptions or parameters for any of these tools, so the subject groupings come from the names alone.